**Which permissions are easy to miss when our S3 bucket gets a new key?**

*I've done plenty of KMS migrations, but never for Enterprise Frontier Safeguards (beta) customer-owned storage. We created the IAM roles with our own tooling.*

Work through the roles and then the key policy. Every role has to be able to use the new key, with `media-erasure` as the only exception. Look closely at the `transcripts` and `review` roles, because their write conditions name the key and need updating too.

The new key's policy must also let Amazon S3 call `kms:GenerateDataKey`, the same way the key policy in your setup file does. S3 Inventory relies on that permission to deliver its daily reports. Make these edits after deleting the External Storage and before registering and activating the bucket again.